The skill named "equibles" is included in the Equibles plugin, a Claude marketplace plugin for stock research on live market data. Its description says to load it before the first Equibles MCP tool call in a conversation. The stated reason is that the skill "holds the call budget, citation and card rules every Equibles answer needs." It is listed alongside the plugin's connector to mcp.equibles.com.